**Q: My code treats `cache_creation` in the Claude Enterprise usage report as a plain number, like the other token fields, and it breaks. Why?**

That field is an object. In a usage row from the Claude API's `GET /v1/organizations/analytics/usage_report`, `cache_creation` divides the input tokens for cache creation between two fields, `ephemeral_1h_input_tokens` and `ephemeral_5m_input_tokens`:

```json
"cache_creation": {
  "ephemeral_1h_input_tokens": 0,
  "ephemeral_5m_input_tokens": 0
}
```

Read those two nested values. By contrast, `cache_read_input_tokens`, `uncached_input_tokens` and `output_tokens` are numbers directly on the row. The endpoint is a legacy report that requires a Claude Enterprise plan and an API key with the `read:analytics` scope; for a new integration, use `GET /v1/organizations/analytics/usage`.